Claude Fable 5.2 was described by an unnamed customer, quoted on Anthropic's AI agents solutions page, as able to handle unfamiliar environments. In the customer's words, "You can just throw Claude Fable 5.2 at new, ambiguous systems it has never seen before, and it will figure out how to actually work within them." The customer compared the model to an incident commander that can send out faster models for quick signals and coordinate.